**Naming, coloring and splitting a Code window**

A person working on several Code sessions in Claude Desktop gained a way to give each window a chosen name and color, switch sessions from that window's own sidebar, and use a separate split view there. These features arrived on 2026-12-18 with v19.39161.4, although not for third-party deployments, which went without them in that version. They belong to session windows, which are opened by choosing File > New Window.